**Searching first: when it fits**

Searching first is the approach in which an app runs one search of its documents and then calls Claude with the results and the question. It suits a feature whose questions are all about one topic, such as a help box on a store's returns page. For "How do I return an order?", one search for returns finds the right articles. The app makes a single request to the Claude API, so the customer gets an answer quickly. The drawback is that it can miss documents when a question needs more than one search.